A Claude API codebase containing model IDs that end in `20250514` may need two separate substitutions. The Opus ID, `claude-opus-4-20250514`, should give way to `claude-opus-4-8`, and the Sonnet ID, `claude-sonnet-4-20250514`, to `claude-sonnet-5-5`, according to Anthropic's recommendations. Neither old ID has worked on the Claude API since the retirement of June 15, 2026, which Anthropic had announced in a deprecation notice on April 14, 2026. The models behind those IDs are Claude Opus 4 and Claude Sonnet 4.